Anthropic flagged a dozen messages from a customer support platform, and Jamal, the analyst who read them, found that just two were a problem. He wants to point at those two without writing a judgment for the other ten, and a single overall answer feels too coarse.

The optional `verdicts` body parameter of Respond to Review Case covers this. On this beta Claude API endpoint, which closes a compliance review case, `verdicts` is an array of conclusions on individual messages of the case. It need not cover every message, so Jamal sends two entries alongside the overall `determination`:

```json
{
  "determination": "violation",
  "policy_categories": ["fraud"],
  "verdicts": [
    {"item_id": "FIRST_ITEM_ID", "determination": "violation"},
    {"item_id": "SECOND_ITEM_ID", "determination": "violation"}
  ]
}
```

The IDs above are placeholders for values from the case's `transcripts`. Each `item_id` can appear once, so a message gets at most one verdict.